The Messages API and `Converse` on Amazon Bedrock place the IDs of an Enterprise Frontier Safeguards (EFS) request in different spots. An EFS request to Claude names the end customer's Bedrock project and the user profile linked to it. Messages takes the project ID in the `anthropic-workspace-id` header and `user_profile_id` in the body. `Converse` takes `projectIdentifier` in the body and `user_profile_id` in `additionalModelRequestFields`. The streaming version of each API follows the placement of its non-streaming form.